# What happens if...? Edge cases in the assistant-ui Managed Agents quickstart

Anthropic's assistant-ui quickstart is a browser chat with a spreadsheet analyst, where each conversation is one Claude Managed Agents session and shell commands wait for approval. These questions cover its behavior when something goes off the usual path.

**...the page is reloaded while a command awaits approval?**
Allow and Deny come back where they were. The request is recorded in the session's event log, not in the browser. The reducer, which turns events into messages, marks the tool-call part with `approval: { id }` and gives the message the status `requires-action`, and the terminal card shows the exact command again, with an optional note available on Deny.

**...the server is killed?**
Every conversation returns after a restart and reload. An old chat is rebuilt by replaying `sessions.events.list()` through the reducer, including its chart, tool calls, approvals and denials. None of it was kept in the app.

**...someone guesses a session id?**
The server key can see the entire workspace, so each route under `/api/sessions/[id]` first calls `ownedSession()` from `lib/owned-session.ts`. An id is rejected unless it parses, resolves, belongs to this quickstart's agent, bears its metadata tag and is unarchived.

**...someone guesses a file id?**
Downloads check the id against the file set of that particular session before sending anything. Uploads are tied to a session too, posting to `/api/sessions/[id]/files`.

**...the agent is moved to a schedule with nobody watching?**
With `always_ask` on bash, the session parks forever, since no click arrives. The quickstart's README recommends `always_allow`, or disabling bash, for scheduled or headless deployments, and keeps `always_ask` for cases where a human is at a keyboard.